**Explaining your architecture to a vulnerability scan**

Suppose `docs/arch.md` describes your system and you want the scan to take it into account. At the Claude Code prompt, enter `/claude-security scan this repository, and read docs/arch.md first`, or name the file when the scan asks. The Claude Security plugin takes as many as 10 files, which must be in the scanned folder, and typed notes work too. Leave out anything outdated or untrusted, since an incorrect claim can conceal a vulnerability. Named files need to be committed, not stashed, for the scan to lead to patches.